How much application code has to be rewritten to send Claude requests through a Google Cloud project on the service Anthropic operates? The calling pattern stays put: `client.messages.create(...)` and `client.beta.sessions.*` are written as they would be with `Anthropic()`. What differs is the object constructed at the start, which becomes the beta SDK client for Claude Models on Google Cloud (Anthropic managed), such as `AnthropicGoogleCloud()` in Python. Identical call syntax does not remove the platform's per-feature availability limits, which still apply.